For a cloud-hosted agent to control a Minecraft bot on someone's laptop, the two need a meeting point. In Anthropic's Agent Battle workshop, the bot opens an outbound WebSocket connection to `/relay/ws`, while that player's own Managed Agent, running in Anthropic's cloud, connects over MCP to `/p/<key>/mcp`. Both endpoints belong to the event server, a single deployment with one URL. The projector loads its cast view from `/` on that server, the host works in `/admin`, and leaderboard data comes from `/api`.